**Keeping the registered issuer URL consistent in SPIRE**

The URL registered with Anthropic as a federation issuer for Claude API access, such as `https://oidc-discovery.prod.example.com`, has to line up with two places in a SPIRE deployment. Issued JWT-SVIDs (signed workload identity tokens) must carry it as their `iss` claim, and its host must serve the OIDC discovery document and signing keys (JWKS). The first is controlled by `jwt_issuer` on SPIRE Server. The second is controlled by the `domains` list of the OIDC Discovery Provider.